A Claude user who wants functions for exotic options, bonds, IRS/CDS or FX can find 62 functions spanning those areas in one plugin in the Claude marketplace on claude.com. The same set of 62 also covers several models: Black-Scholes (abbreviated BS), Heston, SABR, Dupire and LSM. The plugin that advertises this coverage is named Pyvar Derivatives.